A solo developer named Tomás is planning the next year of an app he builds on Claude. His worry is timing: models seem to improve so quickly that he is unsure how to think about what comes next, and he wants to hear how someone at Anthropic frames the question before he sets priorities.

One session at Code w/ Claude 2026 San Francisco, Anthropic's developer conference, took up this subject. Titled "The capability curve" and given by Alex Albert of Anthropic on May 6, 2026, it was described this way: "Frontier models are getting more capable, fast. Where the curve is going, and what it means for developers building on Claude." By that description, rapid capability gains were the starting premise, followed by two topics: the curve's direction and its consequences for developers like Tomás. He can watch the session's recording.